**Q: Getting a 400 from the Claude API: `role 'system' is not supported on this model`. What's wrong?**

The model you requested does not accept mid-conversation system messages, which are `{role: "system", ...}` entries placed inside the `messages` array. The feature is model-gated: only some models support it, and an unsupported model answers with a 400 carrying exactly the message you quoted.

A missing beta header is not the cause, since the feature needs none and runs on the regular `client.messages.create` in the TypeScript SDK. Look at the `model` value instead. Either switch to a model that supports mid-conversation system messages, or remove the entry from `messages` and put the instruction in the top-level `system` parameter. Editing top-level `system` changes the cached prefix, so prompt caching is invalidated from that point on.